**Turning a cloud session's branch into a pull request or a draft**

Once the diff in a Claude Code cloud session looks right, one click on the **Changes** card opens a pull request whose title and description are generated for you. That click goes to the **Create PR** button. A draft takes three steps: right-click the button, pick the draft option to switch the button's action, and click the button afterward. The option in that right-click menu is named **Create draft PR**.